After the fourth tuning round of a museum audio-guide script generator, the developer notices that the new prompt quotes phrases from the test cases almost word for word. The score looks inflated. Renaming the version "DO NOT TRUST" feels crude, yet teammates need to be told.

The hillclimb state schema (v2) gives each variant, meaning each version being compared, a `suspicious.note` field for this doubt. The developer writes the concern there, for instance that the prompt echoes test-case wording. In the hillclimb eval report, `report.html`, the variant then carries a WARNING badge, and hovering over it reveals the note.

The note flags the variant and does nothing more. It does not exclude the variant from tables or charts, so the inflated score still appears beside the other versions. Anyone expecting the flag to hide the result will find it displayed in full, with the badge attached.